**Which credentials and organizations can manage tunnel certificates**

Someone who already manages tunnels through `anthropic_beta_tunnel` in the Anthropic Terraform provider may wonder whether the CA certificates attached to those tunnels follow different access rules. They do not. Whatever credentials and organizations the API accepts for the tunnel resource, it also accepts for the resource that manages a tunnel's CA certificate, which is named `anthropic_beta_tunnel_certificate`.